**Our backend does everything through a Claude API SDK. If we start defining agents as files with `ant apply`, are we locked into running them from the command line as well?**

You aren't. `ant apply`, a command in the `ant` CLI (version 1.30.0 or later), creates and updates Claude API resources from files in your repository. To run an agent you applied, you start a Managed Agents session, and you can do that from either the `ant` CLI or an SDK.

One workable split is to define the agent in a file and apply it:

```bash
ant apply agents/summarizer.md
```

Your backend then starts sessions through its SDK. The apply output shows the new agent's ID, such as `agent_011CYm1BLqPXpQRk5khsSXrs`, and the lockfile `claude-lock.json` records it. Commit that lockfile so later applies update the same agent instead of creating a new one.